Halfway through drafting a change to the Model Context Protocol (MCP), a logistics-software engineer named Amara notices a weak spot: her idea would give the protocol a second way to do something it can already do. She is tempted to leave that out and hope nobody notices.

Leaving it out is the wrong move. MCP Core Maintainers cite the MCP design principles when they accept or reject a Specification Enhancement Proposal (SEP), and one of those principles, convergence over choice, holds that there should be one way to solve a problem in MCP. A proposal that cuts against a principle should say so and argue why. Amara therefore adds a passage to her SEP that names convergence over choice, states plainly that the proposal runs against it, and makes the case for why the change is still worth adopting.